# Troubleshooting: features missing from Claude Code in a ZDR organization

These symptoms appear in Claude for Enterprise organizations that have Zero Data Retention (ZDR) enabled for Claude Code. ZDR is the arrangement under which Anthropic does not store session prompts and responses, except to comply with law or combat misuse. Each symptom below is expected behavior.

**Artifacts cannot be used in Claude Code.**
Claude Code with ZDR does not offer artifacts. Members may still come across artifacts in chat conversations and Cowork sessions, but those fall outside ZDR. Such artifacts, Claude Docs and Claude Sheets among them, are kept until they are deleted unless the organization sets a retention period for them.

**Claude in Chrome does not work from Claude Code.**
The Claude in Chrome browser extension is unavailable in Claude Code when ZDR is on. Outside Claude Code, members can continue to use the extension if their organization allows it. That use has no ZDR coverage and follows standard data retention policies.

**The analytics dashboard shows no contribution metrics.**
ZDR organizations see usage metrics only, because contribution metrics are not offered to them. Claude Code Analytics itself sits outside ZDR. It holds no prompts or model responses, yet it does collect productivity metadata, for example account emails and usage statistics.